**Two cases where Escape doesn't get you out**

Tomasz, a developer who works by keyboard, is used to tapping Escape to back out of what Claude builds beside a chat. One morning it fails him twice: once in a tool with view-code and download controls above it, and once in a design filling its own page.

Both are known exceptions for Claude artifacts. The first is a legacy artifact, recognizable by controls at the top of the panel to view the code, copy the content, or download it. Legacy artifacts don't have the Escape route out of the artifact's content.

The second came from the Artifacts tab. An artifact opened there on its own page has no panel to close. The full sequence, where Escape steps outward to the artifact panel and then closes it, belongs to new artifacts opened from a conversation.